# Worked example: connecting an issue tracker to Claude Tag

Acme has launched Claude Tag, so Claude already answers mentions in its Slack workspace. The team now wants Claude to read its issue tracker through an account that belongs to Claude. The same procedure fits any tool other than GitHub.

**Mailbox.** Priya opens the company's email admin console and creates a new user, just as she would for a new hire. Any address works; she picks `claude@yourcompany.example.com`. Invitations and verification emails for Claude from every tool will arrive in this inbox.

**Membership.** In the tracker's member settings she invites that address, opens the invitation from Claude's inbox, and finishes the account, password included. Claude only needs to read issues and the tracker offers a read-only role, so she assigns it as the narrowest role that covers the work. Had the tracker offered service accounts, she would have created one in its admin settings instead of sending an invitation, scoped read-only or to the specific project.

**Credential.** Signed in as Claude, she creates the credential that the tracker's connection guide names, which is usually an API key or personal access token, and copies it. Since Claude's account owns it, the tracker's audit log will show Claude's actions under Claude's name.

**Connector.** She goes to **Organization settings > Claude Tag**, opens the **Claude's connectors** tab under **Claude's access**, clicks **Add**, adds a connector for the tracker, and pastes the key. Before saving she checks where the connector applies, because the first credential added for a service from this tab turns on in every workspace and channel the moment it is saved.

For the next tool, Priya starts at the membership step and reuses the same email address.